On claude.ai and in the Claude apps, Claude Sonnet 5.5 runs with a system prompt, and Anthropic makes that prompt readable. Anyone looking for it should go to the Claude Platform release notes and find the part devoted to system prompts. The entry for this model carries the model's ID, `claude-sonnet-5-5`, at the end of its URL: https://platform.claude.com/docs/en/release-notes/system-prompts/claude-sonnet-5-5. The stated scope of that prompt is claude.ai and the Claude apps.